`served_version_id` is the field on a plugin object in the Claude Enterprise Plugins API that identifies the version members are served. It shows whether an upload went live: read the plugin, then compare the field with the `id` in the create-version response. In the Anthropic Python SDK, with `version` holding that response:

```python
client = anthropic.Anthropic()

plugin = client.organization.plugins.retrieve("plugin_01Hq3vX8kZcN2mB7pR4tY9wL")
print(plugin.served_version_id == version.id)
```